**Activity Feed access for single-organization Compliance API keys**

Compliance API keys restricted to one organization can read more of the Activity Feed under a change dated December 8, 2026. They return sign-ins, sign-outs, and changes to the parent organization's security settings. The change reaches parent organizations gradually, and keys for the parent organization return the same activities as before. A page of the feed can hold fewer than `limit` activities, so keep paging until `has_more` is `false`.